Priya writes Python for a logistics startup and spends most of her day in PyCharm. She wants an AI coding agent from an outside company, and she would like to skip the hunt for an add-on and a second monthly bill. Anthropic's customer case study on JetBrains describes an option that fits. JetBrains, the maker of IntelliJ IDEA, PyCharm and other IDEs trusted by more than 15 million developers worldwide, integrated Claude Agent as its first third-party coding agent available directly inside the IDE. An IDE, or integrated development environment, is the editor in which developers write and manage their code. According to the case study, Claude Agent requires no additional plugins or subscriptions, so Priya can use it within the PyCharm workflow she already knows.